Before approving a label-scanning feature, a product manager at a gym chain wants to see what the output looks like, so she can tell the app team what they would receive.

The Claude Cookbook's vision-with-tools recipe gives a concrete example. It is a Python notebook for the Claude API that sets the model to `claude-opus-5-5`, sends a sample nutrition label image, and supplies a custom tool called `print_nutrition_info`. Claude's tool call carries the extracted values as its input, and the code prints the tool name and that input directly as the structured result:

```
=======Claude Wants To Call The print_nutrition_info Tool=======
{'calories': 200, 'total_fat': 15, 'cholesterol': 30, 'total_carbs': 30, 'protein': 5}
```

By the tool's field descriptions, that is 200 calories, 15 grams of fat, 30 milligrams of cholesterol, 30 grams of carbohydrates and 5 grams of protein per serving.